**We don't use Limble and have no CMMS connector hooked up. Can we run breakdown-to-next-report, and what do we give up?**

You can, and running with no live CMMS connector is the default for this Claude for Manufacturing skill. The chain still goes end to end. Step 2, where the evidence is read, takes maintenance history from a scheduled export in place of live tickets, and everything downstream is unchanged. The loss is the chain's real-time character. A breakdown is happening now and a nightly export is not, so the tickets closest to the event are the ones missing. The skill describes itself as the chain that changes most when the connector is absent.